# How to Sync and Clean Up TASKS.md with `/productivity:update`

This procedure covers the task-list half of the `update` skill in the productivity plugin from Anthropic's anthropics/knowledge-work-plugins repository. `TASKS.md` is the plugin's markdown task list.

**1. Have the files in place.** The skill tells Claude to start by reading `TASKS.md` and the `memory/` directory. If they don't exist, Claude is to suggest running `/productivity:start` first.

**2. Run the command.**

```bash
/productivity:update
```

**3. Let Claude look for assigned work.** Claude is instructed to fetch your open or in-progress tasks from two kinds of place. One is a project tracker such as Asana, Linear or Jira, used only if an MCP for it is available. The other is GitHub Issues, used only if you are in a repo:

```bash
gh issue list --assignee=@me
```

When neither is available, the skill skips ahead to triage.

**4. Review the diff.** Each external task is compared with `TASKS.md`. A task missing from the file is offered for adding. A task already there is skipped, with fuzzy title matching absorbing minor wording differences. A task that appears only in `TASKS.md` is flagged as potentially stale. An Active task that was completed externally comes with an offer to mark it done. You decide what to add or complete.

**5. Triage what has gone stale.** Among Active tasks, the skill flags those with due dates in the past, those in Active for 30+ days, and those with no context, meaning no person and no project. For each one, you choose whether to mark it done, reschedule it or move it to Someday.